**Researcher, writer, editor on one article at a time: which workflows setting?**

*My manager asked for this three-role crew on Claude Managed Agents. I copied `workflows: {"type": "disabled"}` from our Q&A bot, since both handle a single thing per request.*

Switch it back to `{"type": "enabled"}`. A team of helpers or specialists that the user asked for counts as a team, and it keeps dynamic workflows on even when it works through one item at a time. The disabled setting on your Q&A bot belongs to a narrower case: one agent delegating a single question's reading to copies of itself through a `{"type": "self"}` roster. Your crew has distinct requested roles, so that exception doesn't cover it. The setting lives in the agent's `multiagent` block, part of the Managed Agents beta.